The Linux transcription example belongs to the Zoom Video SDK skill in the partner-built Zoom plugin, which lives in Anthropic's knowledge-work-plugins GitHub repository. It lays out a typical transcription pattern in three steps. First, the application captures raw audio per user, if that is supported. Second, it feeds the audio to ASR, meaning automatic speech recognition. Third, and only optionally, it posts the results back through chat or an external UI. The file is `partner-built/zoom-plugin/skills/video-sdk/linux/examples/transcription.md`.